After adding a friendly sign-off to a hotel concierge bot's prompt, a developer sees the eval score leap far higher than any earlier change managed. Another language model grades the answers, a setup called model-as-judge.

The Claude API skill's hill-climbing workflow (`/claude-api hillclimb`), which iteratively improves a Claude-powered app against a fixed eval, treats this as suspicious before treating it as good news. The trigger is a jump larger than the change could plausibly explain. A gamed LLM judge looks exactly like a breakthrough until someone checks.

The check is manual. A handful of outputs are read by hand and shown to whoever owns the eval, to confirm that the judge isn't rewarding a surface pattern the change happened to introduce. Here the developer asks whether the restaurant suggestions really improved or whether the judge simply favors the sign-off.